A small studio inherits a crossword-hint generator from a contractor. Every request to the Claude API carries a hard-coded number that limits how much Claude reasons before it writes a clue, and nobody knows whether to copy that pattern into the next feature.

That number is `budget_tokens`, and the pattern is extended thinking, which gives Claude a fixed thinking budget:

```json
{
  "thinking": {"type": "enabled", "budget_tokens": 2048}
}
```

Extended thinking is a deprecated setting for earlier models. It is meant for cases where adaptive thinking isn't available, so the studio should keep it only if that describes the model it calls. Otherwise the path forward is migration, which means moving each request that sets `budget_tokens` to adaptive thinking and effort. Adaptive thinking is the `thinking.type.adaptive` setting, and effort is controlled through `output_config.effort`.